A database-migration agent has three jobs: run shell commands, rewrite configuration files, and keep notes between work sessions. Its maker sells it to some customers whose Claude API organizations have zero data retention (ZDR) and to others with HIPAA readiness, and wants a single build for all of them.

Three client-side tools on `/v1/messages` match those jobs. The `bash` tool handles commands and the `text_editor` tool handles file edits; both run in the customer's own environment. The `memory` tool keeps the notes in client-side storage, where the customer controls data retention.

All three are eligible for Legacy ZDR, for Enterprise Frontier Safeguards (EFS) ZDR, which is in beta, and for HIPAA readiness, so one tool set serves both groups. Swapping `bash` for the `code_execution` tool would break that: it is eligible for neither arrangement, and its container data is retained for up to 30 days.